# Code review: a script that "approves" Claude Enterprise limit requests

**Context.** The script targets the Claude Enterprise Admin API (public beta, Enterprise plans with usage credits enabled). Its purpose is to grant a member's pending spend limit increase request, which is the member's ask for a higher usage credit cap.

**Submitted code**

```bash
curl -X POST "https://api.anthropic.com/v1/organizations/spend_limits" \
  -H "x-api-key: $ANTHROPIC_ADMIN_KEY" \
  -H "content-type: application/json" \
  -d '{"scope": {"type": "user", "user_id": "user_01AbCdEfGh"}, "amount": "75000"}'
```

**What is correct.** This is a valid way to set a per-user override. With a `write:spend_limits` key, it returns the written SpendLimit object, and as an upsert it overwrites any override that the user already has.

**Blocking issue.** Setting a limit directly does not transition the member's pending request, so the request stays `pending` after this runs. Resolving it takes the approve endpoint.

**Suggested change**

```bash
curl -X POST "https://api.anthropic.com/v1/organizations/spend_limit_increase_requests/slir_01AbCdEfGhIjKlMnOpQrSt/approve" \
  -H "x-api-key: $ANTHROPIC_ADMIN_KEY" \
  -H "content-type: application/json" \
  -d '{"amount": "75000", "suppress_notification": true}'
```

The replacement uses the same `write:spend_limits` scope and does both jobs: it writes a per-user limit at `amount` for the requester and marks the request `approved`.

**Other comments**

- Keep supplying `amount` yourself. Members' requests carry no requested figure, and the field is required as a non-negative integer decimal string in minor units.
- `suppress_notification` defaults to `false`. Set it to `true`, as above, only when Anthropic should not email the member about the approval, for example because your own system notifies them.
- `period` can be left out, since it defaults to `"monthly"`.
- To log the new limit, read the extra `spend_limit` field on the approved SpendLimitIncreaseRequest in the response.